Claude Tag is a Slack integration. Its job is to bring Claude into the Slack channels that a team uses, where Claude appears as `@Claude` and channel members can hand it tasks inside a thread. The integration is offered to organizations on Team and Enterprise plans. Claude Tag runs as the organization's shared identity, and the access it has is configured by admins.